**Slashes copied from URL routes in a smart-home assistant**

To save time, the maker of a smart-home voice assistant plans to reuse backend routes such as `lights/set` and `thermostat/set` as the labels Claude calls functions by. Speakers and blinds come next, each with its own "set" action.

On the Claude API, the `name` of a user-defined tool (one whose definition the developer writes) must match this regex:

```text
^[a-zA-Z0-9_-]{1,128}$
```

That allows 1 to 128 characters drawn from letters, digits, underscores and hyphens, so slashes are out. Replacing them with underscores gives `lights_set` and `thermostat_set`, which also follows the recommended namespacing: when tools span several services or resources, prefix each name with the service, as in `github_list_prs` or `slack_send_message`. The prefix keeps tool selection unambiguous as the library grows, and it is especially important when the assistant uses tool search.